**A checklist before the rollout**

Tom administers systems for a small accounting-software vendor and has been asked to get Claude Code billing through AWS by Friday. He wants to know what must exist beforehand, and whether every laptop needs the AWS CLI.

Configuring Claude Code for Claude Platform on AWS, the Anthropic-operated Claude API with AWS authentication and billing, requires:

- An active Claude Platform on AWS subscription through AWS Marketplace
- A workspace in the AWS-linked Anthropic organization, with its workspace ID
- Either an IAM principal with permission to invoke the Anthropic service, or an API key scoped to the workspace
- For SigV4 authentication, in which requests are signed with AWS credentials: credentials in the environment, in `~/.aws/credentials`, or from an attached IAM role

The AWS CLI is required only for the SSO login flow, so Tom installs it just for colleagues who sign in that way.